**Interpreting a 400 when registering a bucket**

An HTTP 400 received while registering a bucket with the Claude API can stand for one of six endpoint-specific problems, so the status should be read together with `error.details.error_code`. That field may hold `grant_required`, `organization_not_eligible`, `provider_not_allowed`, `unsupported_region`, `access_transparency_required` or `user_profile_not_found`. General HTTP errors remain possible as well. These six are the 400-status codes of Create External Storage, the beta endpoint at `POST /v1/organizations/external_storage` that requires `efs-2026-10-01` in the `anthropic-beta` header.